The pair `--transform-error error.message --raw-output` splits its work between two `ant` CLI flags. The first reduces a Claude API error response to its `error.message` field, and the second prints that field without quotes.

```bash
ant beta:agents retrieve --agent-id agent_011CZZVDfwpymJkThABEftc3 \
  --transform-error error.message --raw-output
```

No agent has this ID, so the body shrinks to `Agent not found.` There is one exception: if the expression given to `--transform-error` matches nothing, the CLI prints the whole response body.